Eight tasks cut off from the network entirely, and the rest limited to an internal package mirror, a few task-specific sites and a short download list with GitHub and the Python Package Index: the agent worked under those limits, without general internet access. It acted through a custom shell tool and a custom file editor tool, run by the harness in a container per task, instead of the built-in tools of Claude Managed Agents. This was Anthropic's setup on August 27 to 28, 2026 for the 74-task public terminal-agent benchmark Terminal-Bench 3.